# How to set up tool approvals in Claude Managed Agents

A permission policy governs whether an agent's tool call runs or waits for review. These steps cover an agent that works in its sandbox and also posts to Slack.

1. **Sort the tools by kind.** Shell and file work comes from the prebuilt toolset, `agent_toolset_20260401`. A third-party service such as Slack, GitHub or Linear is reached through an MCP server, and each server implies a credential to collect at session setup (a Linear API token for Linear MCP, for instance). Add a custom tool only if your own app must answer the call. You supply its name, description and input schema, and you write the handler.

2. **Let the server judge routine calls.** Set the toolset's default (YAML notation):

   ```yaml
   type: agent_toolset_20260401
   default_config:
     permission_policy: {type: auto}
   configs: [{name: web_fetch, enabled: false}, {name: web_search, enabled: false}]
   ```

   Under `auto`, calls judged safe run, high-risk calls are denied, and a call that the server cannot judge is paused.

3. **Mark the tools that need a person.** Put `always_ask` on any tool that someone must review first. Since `auto` runs whatever it judges safe, a required review needs this policy.

4. **Leave `mcp_toolset` at its default.** That default is already `always_ask`, so Slack posts wait for review.

5. **Turn on async tools.** With them, an approval holds only its own call. The agent keeps working and answering messages while tool calls run. They can add cost, and you can turn them off.